Someone who wants the complete data on AI use in the economy, rather than answers to questions asked through Claude, can get it for free from Anthropic's website. When Anthropic introduced its claude.ai connector for exploring this data, it stated: "The full datasets stay freely available on our website." The datasets in question are those of the Anthropic Economic Index.